**A greeting with no name to show**

An app that wants to greet people by full name after signing in with Claude (Beta Service) may find nothing to display. Either the authorization request lacked the `profile` scope or the account has no name, and in both cases the ID token omits `name`. A value echoed from the authorization request is conditional too: an app that sent none finds no `nonce`. For the moment the person last authenticated to Claude, the claim to read is `auth_time`.